The `anthropic-workspace-id` header names the workspace for Claude API requests when the API key in use is not scoped to one workspace. In the TypeScript SDK it is set once, through the `defaultHeaders` option of the `Anthropic` constructor. Its value is a workspace id, shown here as the placeholder `wrkspc_...`.

```typescript
import Anthropic from "@anthropic-ai/sdk";

const client = new Anthropic({
  defaultHeaders: { "anthropic-workspace-id": "wrkspc_..." },
});
```